**My understanding is that `/ralph-loop` keeps its state in a file under `.claude` and runs until it hits either the promise or the iteration cap. Have I got that right?**

That matches what the help command of the Ralph Loop plugin for Claude Code describes. Running `/ralph-loop` creates the state file `.claude/.ralph-loop.local.md`. Claude works on the task, and each time it tries to exit, the stop hook intercepts the attempt and feeds back the same prompt, so Claude sees its earlier work. The loop ends under one of two conditions: the completion promise, a phrase set with `--completion-promise`, is detected, or the maximum number of iterations set with `--max-iterations` is reached.